**Checking my understanding: on a Clinical Trial Forecast trial card, efficacy results are reported arm by arm and include a placebo-adjusted difference with a confidence interval?**

Yes. The skill's `trial_checklist_condense` prompt, which has Claude write one trial's card as `card_markdown`, specifies that field this way:

```
headline results per arm (responder n/N or mean±SD, placebo-adjusted difference with CI) or expected readout
```

Each arm's headline result is given in one of two forms, either responder n/N or mean±SD. The placebo-adjusted difference accompanies these, along with its confidence interval (CI). The format also allows an alternative, which is to give the expected readout in place of headline results. On the card, this field sits between the primary endpoint with its timepoint and the `met primary?` field.